**Deadline for the standalone Claude Science app?**

There are two dates, depending on plan. Anthropic's December 2, 2026 changelog entry said existing users of the standalone Claude Science app could keep using it, where it was already installed, until December 16, 2026. Enterprise plans got a later cutoff of January 8, 2027. The allowance was described for existing users on their current installations. After the applicable date, the entry said, people can use Claude Science (beta) once it is available to them in Claude.